Marek, who maintains a tenant help line for a property company, has been timing replies with a stopwatch to guess whether Claude is reusing the long building rules his app sends each time. The Claude API reports this directly.

With prompt caching, the text from the start of the request through the block marked `cache_control` is the prefix. The response's `usage` field (`print(response.usage)` in the Python SDK) shows what happened to it:

- `cache_creation_input_tokens` counts tokens written to the cache.
- `cache_read_input_tokens` counts tokens read from the cache.
- `input_tokens` counts only the tokens after the marker.

Working caching shows a write on the first request and reads on later ones. For example, a first question might report 3,010 written, 0 read and 9 input tokens, and a second might report 0 written, 3,010 read and 12 input tokens. The 9 and 12 are the questions themselves.